While testing his firm's setup, an IT administrator traces a security bug and finds that it lives in an outside service that the Claude for Financial Advisors plugin connects to, not in the plugin's own files. He has to decide who should hear about it.

The scope of the plugin's security policy settles the question. That policy, SECURITY.md in the anthropics/claude-for-financial-advisors repository, covers the contents of the repository, meaning the skill, agent, and connector definitions. A vulnerability in one of the third-party services that the plugin reaches through connectors falls outside it and should go to whoever maintains that service. The policy treats vulnerabilities in Claude itself the same way, sending them to their respective maintainers. The administrator therefore contacts the maintainers of the outside service. Had the flaw been in a connector definition inside the repository, the policy would have covered it.